A marketing agency's reporting service, written in Go, keeps one Claude Platform key for its staging jobs and another for its live jobs. The program loads both from its own configuration at startup and must choose one per job, so a single value picked up from the shell will not do.

The Anthropic Go SDK accepts an explicit API key through a client option from the `github.com/anthropics/anthropic-sdk-go/v2/option` package:

```go
client := anthropic.NewClient(
    option.WithAPIKey("your-api-key"),
)
```

In the agency's code, the placeholder string becomes a variable holding the key selected for that job.

`option.WithAPIKey` is intended only for situations like this one, where a specific key must be injected. In the ordinary case, and especially in local development, `anthropic.NewClient()` without arguments is preferred. It finds `ANTHROPIC_API_KEY`, `ANTHROPIC_AUTH_TOKEN` or an `ant auth login` profile, and no key is hardcoded.